Travelers paste long chains of booking emails into a trip-itinerary builder, and the developer learns how big a prompt was only after Claude Opus 5.6 has answered it. Token counting on the Claude API reports the input tokens of a message before it is sent. The endpoint, `/v1/messages/count_tokens`, takes the same structured inputs as message creation. In the Python SDK:

```python
import anthropic

client = anthropic.Anthropic()

response = client.messages.count_tokens(
    model="claude-opus-5-6",
    messages=[
        {"role": "user", "content": "Build an itinerary from these booking emails: ..."}
    ],
)

print(response.json())
```

The reply holds `input_tokens`, an estimate that can differ slightly from actual usage. The call is free, subject to its own requests-per-minute limits.

Because this step sends the prompt to a second endpoint, its data handling status is worth knowing. `/v1/messages/count_tokens` is eligible for zero data retention, with restrictions that apply to Covered Models, and it is also eligible for HIPAA readiness.